# Incident review: a sub-agent that lost its reasoning after every restart

**Setting.** An example Python research agent on the Claude API runs sub-agents on Claude Fable 5.2. This model has preserved thinking: each `thinking` block is bound to the conversation before it, and changing that earlier content costs the later reasoning or fails the request.

**Symptom.** Sub-agent conversations kept their reasoning until the worker restarted, then lost it on resume. One attempted fix produced a 400.

**Cause 1: system messages were never saved.** The store persisted user and assistant turns only. A mid-conversation `role: "system"` message belongs to the checked record, so it must be saved and replayed, and sub-agent transcripts are no exception. Regenerating it from current state on resume would also have been an edit, as would rewording or deleting it.

**Cause 2: history was rebuilt from dataclasses.** The loader stripped text and coerced tool arguments:

```python
args = normalize(block["input"])
block["input"] = args        # overwrites what the API produced
```

Round trips of this kind, whether through dataclasses, ORM objects or a normalizing pass, alter interior whitespace, number formatting, keys and string-versus-block shapes. The corrected code leaves the original alone:

```python
args = normalize(copy.deepcopy(block["input"]))   # for execution only
```

The store now keeps the `messages` array exactly as sent and assistant content exactly as received, with `tool_use.input` as the API produced it and text blocks untrimmed.

**Cause 3: the 400.** The first patch reinserted a system message directly after an ordinary assistant text reply. A mid-conversation system message is accepted only after a user message, or after an assistant message that ends in a server-tool result. Any other position returns a 400, and that error concerns placement, not the binding of thinking blocks. Replaying each message at its original position resolved it.